`cold-start-interview` is a skill in the `product-legal` plugin, which is part of Anthropic's GitHub repository anthropics/claude-for-legal. It connects to the user's launch tracker, reads the company's past launch reviews and learns the company's risk calibration, meaning what that company actually blocks and what it lets ship. Its description lists three occasions for using it: a fresh install of the plugin, onboarding product counsel, and a plugin config that still has placeholders in it.